**New `jti` values during Claude Tag's token reuse window**

The token ID claim, `jti`, doesn't stay fixed for a whole reuse window in Claude Tag's federated agent access. Although a token is reused for a session's requests to the same gateway for about five minutes, a busy session can use many tokens at the same time. A gateway therefore sees new token IDs within those minutes as well as repeated ones.